**I want to grab the actual video frames and audio samples from a Zoom session on Windows, and maybe push my own media back in. Can the Video SDK do both?**

It can, going by the `video-sdk/windows` skill in the partner-built Zoom plugin from Anthropic's knowledge-work-plugins repository. The skill describes the Zoom Video SDK for Windows as a C++ library with raw data access, meaning you can capture video frames in YUV420 format and audio as PCM. It also supports raw data injection, which sends your own audio or video into a session.

The same library handles joining and leaving sessions, screen sharing (either a real screen or a custom share source that you inject), and cloud recording, which stores session recordings in the Zoom cloud.